**Q: I thought "Not eligible yet" only showed up for rejected applicants. We had been approved for Enterprise Frontier Safeguards, so why is our page showing it?**

The status covers two cases. On an Enterprise Frontier Safeguards (EFS, in beta) application page in Anthropic's Verification Portal, **Not eligible yet** means either that Anthropic didn't approve the application or that the approval ended. For a company that was approved earlier, it's the second case.

Your next move is the same in both. Read the page to see whether it says when you can apply again. If it does, wait until that time and click **Apply again**. If the page says nothing about when you can reapply, click **Contact support**.